**Four invocations of the preserved-thinking probe**

`shared/preserved-thinking-migration/drop_block_probe.py` takes a directory of captured Claude API conversations, one per file, and tests whether their thinking blocks survive the prefix check on preserved-thinking models such as Claude Fable 5.2.

```text
python3 shared/preserved-thinking-migration/drop_block_probe.py captures/ --dry-run
python3 shared/preserved-thinking-migration/drop_block_probe.py captures/ --yes --count-tokens --mode error
python3 shared/preserved-thinking-migration/drop_block_probe.py captures/ --yes --json probe.json
python3 shared/preserved-thinking-migration/drop_block_probe.py captures/ --yes --mode error
```

Line one validates the capture, prints the plan and sends nothing. Line two is a free token-counting pass whose 400s mark breaks. Line three replays in `drop_block` mode. Line four sets `prefix_mismatch_behavior` to `"error"` to obtain the 400 text. The last two are billed.